# Choosing and Changing a Model: The Questions Bubble Weighed

Bubble, a no-code app development platform, evaluated multiple model providers before selecting Claude for the AI agent in its editor. Its decisions, as reported in the Claude case study on Bubble, can be read as a set of questions for a team facing a similar choice.

**Does the model reason well?** "Reasoning quality is a top consideration," said Zachary Tessler, Bubble's AI Engineering Lead. "It helps a user decompose complex and potentially ambiguous requests into discrete actions that address their query."

**Is it fast enough?** Low latency was a priority because the agent had to keep pace with people building apps in real time.

**Who stays in control?** Bubble wanted the agent to surface its plan and let users approve changes before anything was applied.

**How hard is the migration?** For Bubble the move itself was small. Tessler said the agent is built in LangChain and LangGraph, so going from other models to the Claude API took minimal work.

**How will regressions be caught?** This was the larger investment. After the switch, Bubble built an internal evaluation suite that tests each model swap against quality, latency and cost.

**Is a larger model necessary?** When Bubble moved to Claude Sonnet 4.6, it matched larger models on output quality while costing less and responding faster. The case study lists reduced inference costs, with app generation quality maintained, among Bubble's results.

**What do users report?** Satisfaction with AI-driven edit requests rose about 30% compared with the previous provider, and positive feedback rates went from roughly 70% to 90%. Better latency and better component and UI generation quality both contributed, according to the case study.